An agent that re-renders its system prompt between requests invalidates earlier reasoning on Claude API models with preserved thinking, such as Claude Mythos 5.2. To observe that under eval conditions, the team keeps the harness exactly as it is, adds `drop_block` to the configuration of the eval runner alone, and logs `input_transformations` response by response. With `drop_block`, invalidated `thinking` blocks are dropped and the request proceeds; for this measurement the setting never goes into production code. The run just described is Arm 2 of the three-arm protocol.